# Code review: swapping the preset for a custom prompt (Claude Agent SDK, Python)

**The change.** An issue-triage agent previously used Claude Code's system prompt through the `claude_code` preset. The pull request replaces it with a long string and states that cross-machine caching through `exclude_dynamic_sections` still applies:

```python
options = ClaudeAgentOptions(system_prompt=custom_prompt)
```

**Comment 1: this replaces the prompt.** A custom string in `system_prompt` takes the place of the default entirely. Only the text of `custom_prompt` is sent, so the preset's tool guidance and safety instructions are gone unless the string supplies them.

**Comment 2: the caching claim is wrong.** `exclude_dynamic_sections` belongs to the preset object form only. The SDK ignores it once a custom prompt is passed. If the goal is a few triage rules plus one cached system prompt for the whole fleet, keep the preset (this needs `claude-agent-sdk` v0.1.58 or later):

```python
options = ClaudeAgentOptions(
    system_prompt={
        "type": "preset",
        "preset": "claude_code",
        "append": "You operate Acme's internal triage workflow. Label issues by component and severity.",
        "exclude_dynamic_sections": True,
    },
)
```

**Comment 3: a large string can stop the process from starting.** The Python SDK hands a string prompt to the CLI subprocess as a single command-line argument. When that argument is over the operating system's length limit, the spawn fails and no API request is ever sent. Linux reports `Argument list too long`.

**Requested change.** Either restore the preset as in comment 2, or, if a full replacement is intended, load the large prompt from disk with the `SystemPromptFile` form:

```python
options = ClaudeAgentOptions(
    system_prompt={"type": "file", "path": "prompts/triage.md"},
)
```